The Work Graph® is Asana's model of how work fits together. It maps every task, project, goal, and conversation on a web of relationships, with defined owners, contributors, and dependencies. The model came out of work that began years before Asana introduced AI agents, when the company's teams were iterating on ways to encode structure and accountability into how teams work together.